**The storage rule for responses with tool calls (Claude async tools)**

The storage rule of an async tool loop on the Claude Messages API says that a response enters `messages` only once each of its calls has a result. It matters during a hold, when the loop leaves a `wait` call unanswered until background work finishes or a time limit passes. An error in that period can't leave a call unanswered, because the response is not stored yet. In Anthropic's Python example, both writes come after the hold:

```python
add_response(response.content)
add_results([*first_results, *late_results])
```